Content modes are part of OpenTelemetry support on Claude Platform, and they come with limits. The same OpenTelemetry support, which is offered as SDK tracing and as API tracing, also defines rules for token counting. A developer adopting tracing for the Claude API therefore has three items to check: the content modes, their limits and the token counting rules.